`claude-3-7-sonnet-20250219` named Claude Sonnet 3.7 in Claude API requests. The digits at the end are part of the ID and should not be mistaken for the retirement date, which fell on February 19, 2026. Anthropic had deprecated the model earlier, on October 28, 2025, when it notified developers of the upcoming retirement on the Claude API. Requests to a retired model fail. For workloads built on Claude Sonnet 3.7, the recommended replacement is `claude-sonnet-5-5`.